**Glossary: cloud platform names for Claude, defined by their vision support**

Vision is image input to Claude. A *base64 source* places the encoded image in the request body. Each entry states which APIs offer vision, the Messages API or Claude Managed Agents, and under what conditions.

**Claude Platform on AWS.** The AWS option whose vision availability equals the Claude API's. Both the Messages API and Managed Agents are available for all models, with no platform-specific restriction listed.

**Amazon Bedrock.** An AWS option with vision in the Messages API and Managed Agents, base64-only in both. Messages API requests are further held to 5 MB per image, counted in base64-encoded form, and to a lower total request size.

**Amazon Bedrock (bedrock-runtime).** A separate AWS entry that lists vision for all models through one API, the Messages API. Images arrive as base64 sources, each at most 5 MB (base64-encoded), inside a lower total request size.

**Claude Models on Google Cloud (Anthropic managed).** The Google Cloud option grouped with the Claude API. It covers both APIs and all models, with no platform-specific restriction listed.

**Claude Models on Google Cloud (Google managed).** The narrower Google Cloud option. Vision is listed for the Messages API only, sources must be base64, and the request size limit is below the Claude API's.

**Microsoft Foundry.** A platform where every model takes images through the Messages API and no source or size restriction specific to the platform is listed. Managed Agents has no vision entry for Foundry.

Reading across the entries, AWS and Google Cloud each have exactly one offering that matches the Claude API: Claude Platform on AWS and the Anthropic managed offering, respectively.